**Our integration test spins up a Claude Managed Agents session in Go. What's the call to get rid of the session at the end?**

Use `client.Beta.Sessions.Delete`, which is part of the beta namespace in the Anthropic Go SDK. It needs the context, the ID of the session you want removed, and an `anthropic.BetaSessionDeleteParams` value that can stay empty. The ID is the `session.ID` you received when the test created the session with `client.Beta.Sessions.New`.

```go
_, err = client.Beta.Sessions.Delete(ctx, session.ID, anthropic.BetaSessionDeleteParams{})
if err != nil {
    panic(err)
}
```

The first return value can be discarded with `_`, but do inspect the error, so that a failed deletion shows up in your test run.